A team running a recipe-planning app keeps its assistant's personality in one file, its tool list in another, and its model name in an environment variable. Every service glues these pieces together slightly differently, so the assistant behaves inconsistently.

Claude Managed Agents, a beta feature of Claude Platform, has a resource for this called an agent. An agent is a reusable, versioned configuration that defines persona and capabilities. It bundles five things that shape how Claude behaves during a session: the model, the system prompt, the tools, the MCP servers (which provide standardized third-party capabilities), and the skills (which supply domain-specific context). The recipe team can put its kitchen-helper prompt in `system`, its model in `model`, and its capabilities in `tools`, `mcp_servers` and `skills`, so that one configuration describes the whole assistant.